Before letting an AI assistant near a customer complaint, a plant manager asks two things: could it email a report to the customer on its own, and could it change records in the plant's official systems?

For the `root-cause-capa` skill in Anthropic's Claude for Manufacturing plugin, the instructions rule out both. Claude drafts the customer-facing pack and hands it to a person; the pack is never sent. Nothing customer-facing leaves without review of the redaction diff, the visible record of what was removed from the internal report. That review is the closing gate of Chain 2, the plugin's name for the sequence this investigation belongs to.

On the second question, the investigation writes nothing back to any system of record. The 8D, the eight-discipline corrective action report, is a document that the quality owner files.